# Six Zoom Layers API layouts compared

The Zoom Layers API lets an app take over a meeting's video display and build a custom layout in its place, according to the Immersive Experiences guide in the Zoom plugin for Claude (in Anthropic's knowledge-work-plugins repository). The guide describes six layout patterns and the key drawing APIs for each.

| Pattern | What appears on screen | Key APIs |
|---|---|---|
| Podcast layout | 2-3 hosts with a custom background | drawParticipant, drawImage |
| Talk show | A large host plus a row of guests | drawParticipant, drawImage |
| Classroom | A prominent teacher plus student thumbnails | drawParticipant, drawImage |
| Branded meeting | A company background plus participant positions | drawParticipant, drawImage |
| Game show | Custom positions with animated overlays | drawParticipant, drawImage, drawWebView |
| Interactive dashboard | Participants plus live data panels | drawParticipant, drawWebView |

All six patterns list `drawParticipant`, the call that positions participants. Four of them (podcast, talk show, classroom and branded meeting) share the same pair of `drawParticipant` and `drawImage`, and they differ only in arrangement. The podcast and branded meeting patterns are described by their backgrounds, while the talk show and classroom patterns make one person larger or more prominent than the rest.

The remaining two patterns bring in `drawWebView`. The game show is the only pattern that lists all three APIs. The interactive dashboard is the only one that does not list `drawImage`, pairing `drawParticipant` with `drawWebView` instead.

For code to study alongside these patterns, the guide points to Zoom's sample app for custom layouts at https://github.com/zoom/zoomapps-customlayout-js.